**Linked Billing Beta Terms: when they're accepted**

The [Linked Billing Beta Terms](https://www.anthropic.com/legal/linked-billing-terms) set out how customers are charged under Linked billing, the beta feature of Claude Platform OAuth that lets customers pay for the Claude usage in your product through their own Claude organization. A developer accepts these terms at the moment of creating the OAuth app that's registered for the product.